Which tool should handle the workspace step, and when? For a Claude Platform application that will use a single user profile under Enterprise Frontier Safeguards (EFS), the tool is the Claude Console. The timing is during organization setup, which you complete, unless it's already done, ahead of getting the whole-application profile approved. This single-profile path is open when you hold the key and bucket and answer No to the question about your end users.